"Why am I being asked to sign in again? I already have claude.ai open." A customer of a dependency-audit bot sends this after clicking the link the bot's developer gave them.

The developer's enrollment link, created on Claude Platform for the customer's user profile, opens Anthropic's Verification Portal at `portal.anthropic.com`. The portal keeps its own login session, separate from the Claude Console and claude.ai, which explains the second prompt. The customer logs in with an Anthropic account, and an existing account for the Claude Console or claude.ai works. Someone who has neither creates an account at this step. If the person belongs to more than one organization, they pick the one to link. The developer adds these points next to the link, so customers expect the login and choose the organization deliberately.